**Q: Our app's users chat with an assistant under our own brand, and the word "Claude" never appears. Whose traffic is that as far as Anthropic is concerned?**

It arrives as yours. Anthropic ties each Claude API request to the organization that makes the call. The people or businesses who use Claude through your product or platform are called end customers, and their requests come in under your organization alongside your own. Branding doesn't change that: the attribution is the same when an end customer never sees the name Claude. If you want Anthropic to be able to tell those end customers apart, the feature for it is user profiles, which give each end customer an ID that you send with their requests.